In Get chat messages, a Compliance API endpoint for Claude Enterprise, a subagent (an agent to which Claude delegates work in a cloud session) is represented by the delegation, the result, and any files and artifacts it creates or sends. Its remaining tool calls, connector and web calls among them, belong to the remote session transcript, which doesn't label them as coming from a subagent. If the subagent runs a skill or another subagent, the calls inside it are not always returned.